**Q: I've been treating `updated_at` on an Anthropic telemetry destination as something that moves whenever anything about the destination changes. Is that right?**

A: No, some changes leave it alone. On `anthropic_beta_telemetry_destination` in the Anthropic Terraform provider, `updated_at` is the time of the last change to the destination's configuration or state.

Two kinds of change don't move it: changes to `delivery_health`, which holds the most recent delivery results, and adding or removing a single workspace on the destination's list. An update that changes the workspace list does move it. An update that sets a header value always moves it too, even when the value is the same as before.